Shutting off an organization's API key permanently is a separate action in the Claude API from pausing it. A disabled key can later be turned back on, whereas the permanent action has no way back once it is done. It is performed with a POST request to `/v1/organizations/api_keys/{api_key_id}/revoke`, the endpoint known as Revoke API Key.